The fields `claude_tag_daily_active_user_count`, `claude_tag_weekly_active_user_count` and `claude_tag_monthly_active_user_count` in the Claude API's Get Activity Summaries endpoint (`GET /v1/organizations/analytics/summaries`) count distinct Slack users active in Claude Tag. Slack users who have not linked a Claude account are included. As a result, these counts can be larger than `daily_active_user_count` (users with token consumption that day) and `assigned_seat_count` (seats currently assigned to members). The endpoint serves Claude Enterprise organizations and needs a key with the `read:analytics` scope.